Philipp Spiess, a software engineer at Sourcegraph, the company that makes the AI coding assistant Cody, assessed the Claude 3 models in Anthropic's case study. He said: "Claude 3 models excel at following instructions, generating production-ready code without requiring manual intervention or code snippets." Spiess added that Sourcegraph was confident it effectively met developers' needs.